**I use Microsoft Edge with Claude Code's browser integration. When troubleshooting, I should look for the host file in Google Chrome's folder, right?**

Look in Edge's own location instead. Claude Code's Chrome integration supports Microsoft Edge through the Claude in Chrome extension, and the native messaging host configuration file that Claude Code installs has a separate Edge path on each platform. If the connection keeps failing after reconnecting and restarting, verify that it exists here:

* **macOS**: `~/Library/Application Support/Microsoft Edge/NativeMessagingHosts/com.anthropic.claude_code_browser_extension.json`
* **Linux**: `~/.config/microsoft-edge/NativeMessagingHosts/com.anthropic.claude_code_browser_extension.json`
* **Windows**: check `HKCU\Software\Microsoft\Edge\NativeMessagingHosts\` in the Windows Registry

On macOS and Linux the file name matches the one Google Chrome uses, and only the directory differs.